**Managing shared-project members and waiting messages in Claude Desktop Code**

A user who spotted a mistake in a message still waiting in the queue of a Code session could deal with that one row after the 2026-07-16 release. Each queued message offered Remove, Send now and Edit in composer, and right-clicking was supported. Owners of shared projects were also served by v1.22209.0 of Claude Desktop: to take someone off a project or grab a link for inviting a person, they used the members dialog.